The value `managed-agents-2026-04-01` identifies the Claude Managed Agents beta, and the SDK adds it automatically when `client.beta.environments.create` builds an environment (a reusable container template). This TypeScript SDK call is therefore complete with only a name and a config:

```ts
const env = await client.beta.environments.create({
  name: "my_env",
  config: {
    type: "cloud",
    networking: { type: "limited", allow_package_managers: true, allow_mcp_servers: true },
  },
});
```

Nothing in the arguments has to spell out the beta string.